**Q: Brand-new store, and Claude asks my memory handler to show a notes file nobody has written yet. Throw an exception? Return an empty string?**

Neither. With the Claude API memory tool (`memory_20250818`), your own application runs each command, and the recommended reply when `view` targets a missing file or directory is `"The path {path} does not exist. Please provide a valid path."` Send it in a `tool_result` block with `is_error` set to `true`:

```json
{
  "type": "tool_result",
  "tool_use_id": "toolu_01C4D5E6F7G8H9I0J1K2L3M4",
  "content": "The path /memories/clients.txt does not exist. Please provide a valid path.",
  "is_error": true
}
```

This string has no `Error:` prefix. The wording is a recommendation, so you can change it if your application needs to. One exception applies: the first `view` of `/memories` itself on an empty store is not an error.